**Load-testing an MCP tool over a connection that is already open**

Keeping 20 calls to a tool in flight for 30 seconds is possible over a connection held by `mcpdo`, the experimental client in the MCP Inspector package. Two consequences follow from the run taking place in the daemon: other commands on that connection wait until it ends, and an interruption with Ctrl+C cancels the in-flight calls without printing a summary. The mode matches the load mode of `mcp-inspector --cli` in flags, defaults, thresholds and summary fields. It is switched on with `--load`:

```bash
mcpdo @my-server tools/call search query:=mcp --load --load-concurrency 20 --load-duration 30
```